**Q: I'm in HR, and the worker-classification skill told me our current contractor is out of scope. I take it this one needs to go to the lawyers rather than stay with me?**

Yes. The worker-classification skill, in the employment-legal plugin of Anthropic's claude-for-legal repository, says that analyzing an engagement that already exists should be privileged, led by an attorney and coupled with a remediation plan. It adds that the work should likely be paired with outside-counsel review, given the dollar and enforcement exposure. Its recommended next step is to escalate according to the escalation table in your plugin configuration. The skill notes that retroactive classification typically routes to the general counsel (GC) plus outside employment counsel, though the routing it recommends is the one your configured table sets.